**Q: When someone joins my Zoom Video SDK session on the web, I assume I should only draw them if their camera is actually on. Is that how it's normally done?**

That matches the example in the custom video guide of the partner-built Zoom plugin for Claude. It subscribes to the `user-added` event, goes through each user in the payload, and renders a participant only when `user.bVideoOn` is true:

```javascript
client.on('user-added', (payload) => {
  payload.forEach(async (user) => {
    if (user.bVideoOn) {
      await renderParticipantVideo(user.userId);
    }
  });
});

async function renderParticipantVideo(userId) {
  const container = createVideoContainer(userId);
  await stream.renderVideo(container, userId, 640, 360, 0, 0, 2);
}
```

`client` is the joined Zoom Video SDK client and `stream` comes from `client.getMediaStream()`. Remote participants are drawn at 640x360 with quality 2 on the 1-to-4 scale.